**Changing which Plugins a Claude Tag Bundle holds**

Setting a Claude Tag Bundle's Plugins means sending the complete new list in `plugin_ids`, because that field overwrites the existing list rather than adding to it. This request empties the list, and null does the same:

```
POST /v1/organizations/claude_tag/bundles/{bundle_id}/plugins

{"plugin_ids": []}
```

A request without `plugin_ids` leaves the list alone. Newly added Plugins have to be available to the organization, but ones already in the Bundle may always stay. The endpoint is Update Bundle Plugins in Anthropic's beta Organization API, and a `GET` on the same path, Get Bundle Plugins, returns the current Plugin identifiers.